**Is there a way to get Claude's thinking or the MCP setup from a transcript?**

*I export local Claude Code sessions with the Compliance API. I see tool calls, but no reasoning and no list of the tools that were available. Am I missing something?*

Nothing is missing from your request; that material isn't in these transcripts. For Claude Enterprise organizations, the local session messages endpoint never includes thinking blocks. Tool definitions are also outside the transcript, and so is MCP server configuration.

What you do get is the activity: user prompts, assistant text, tool calls, and the text portions of tool results. MCP tool calls and results appear in the ordinary `tool_use` and `tool_result` shapes, so you can see that a tool was called even though its definition and server configuration are absent.